A subtitle-translation pipeline in Java has to send Claude a header, a query parameter and a body field for which no builder method exists. The engineer is about to drop down to a raw HTTP client for that one call.

The Anthropic Java SDK can carry undocumented parameters itself. The builder of a params class, such as `MessageCreateParams`, has one method for each location (the names below are placeholders):

```java
MessageCreateParams params = MessageCreateParams.builder()
    .maxTokens(1024L)
    .addUserMessage("Translate this subtitle into Italian")
    .model(Model.CLAUDE_OPUS_5_6)
    .putAdditionalHeader("Secret-Header", "42")
    .putAdditionalQueryParam("secret_query_param", "42")
    .putAdditionalBodyProperty("secretProperty", JsonValue.from("42"))
    .build();
```

The body value is wrapped in `JsonValue`, the SDK's class for JSON values.

For security reasons, only trusted input belongs in these methods. Whatever goes into a `putAdditional` method can replace something the client sets, a header for instance, and when the same name was already set on the builder, the SDK can send both values.